**What prompts Anthropic to send `user_profile.program_status_updated`**

Anthropic sends `user_profile.program_status_updated` to the webhook endpoint that a platform has subscribed on Claude Platform. Its meaning is tentative: one customer's Enterprise Frontier Safeguards (EFS) status might have changed. Typical occasions are an approval by Anthropic, a withdrawal of that approval, an EFS feature turning `inactive`, and the platform ending EFS for the customer. Those four are examples and not a complete list. Some changes send nothing at all, such as the deletion of a user profile.